The `data-consolidate` skill in Anthropic's Claude for Manufacturing plugin reads routings, meaning the operations, work centers, and setup and run standards for each part and revision. It gets them from NetSuite where manufacturing routings are licensed. Otherwise it uses an ERP export or an Excel sheet dropped in, as CSV or XLSX. With Infor M3 as the ERP, routings always come from the export.